At a biotech company, an informatics lead named Declan has his own field definitions, a central catalog that holds them, and one in-house instrument whose files use a proprietary format. He needs an off-the-shelf converter to respect all three.

The instrument-data-to-allotrope skill, from the bio-research plugin in Anthropic's anthropics/knowledge-work-plugins repository, converts instrument files to Allotrope Simple Model (ASM) format. It is an example skill and lists three ways for an organization to customize it:

1. Modify the `references/` files to include the company's specific schemas or ontology mappings.
2. Use an MCP server to connect to the systems that define those schemas, such as a LIMS, data catalog or schema registry.
3. Extend the `scripts/` to handle proprietary instrument formats or internal data standards.

Declan's field definitions go into `references/`, his catalog connects through an MCP server, and the in-house format is handled in `scripts/`.